Cleanup code in a `finally` block stops an agent's running jobs whenever the tool loop ends, including when it ends because the Claude API was briefly overloaded. With async tools on the Messages API, those jobs can be test runs or builds that take minutes, while the SDK's default of 2 retries can run out in seconds. More retries on the SDK client guard against losing the work. In Python the setting is `max_retries`, and `max_retries=10` is a suitable value.